A retail analytics tool sends Claude the same long instructions on every call, followed by freshly fetched sales rows and a one-off question. The developer switched on caching with the Claude API's top-level `cache_control` field and expected savings, but each call now carries an extra charge.

That field enables automatic caching, which puts the breakpoint (the end of the cached prefix) on the last cacheable block. Here that is after the unique rows, so every request pays the cache write premium on bytes that are never read back.

An explicit marker at the end of the shared portion, used in place of the top-level field, removes the surcharge:

```json
"system": [
  {"type": "text", "text": "<shared instructions>", "cache_control": {"type": "ephemeral"}}
]
```

The rows and question follow without a marker. The same applies to any prompt ending in per-request context.